A wedding-planning service is about to ship two Claude features, a vendor email drafter and a seating-chart solver. The product manager suggests trusting whatever Claude does out of the box and adjusting if couples complain.

The control in question is the effort parameter, which sets how many tokens Claude spends on a response. Recommended practice is to set it explicitly, through `output_config.effort` on Messages API requests, and to test it on your own use cases before deploying.

Three facts support that. Defaults differ by model. The right starting level depends on model and workload: Claude Sonnet 4.6 defaults to `high`, yet `medium` is its recommended level for most applications. And a level's impact varies by task type, so results on emails may not predict results on seating charts. The team should run real samples of each job at several levels and compare.